A finance controller wants the plant's business system linked up, and he has two questions: what he must type in, and whether the link can alter records.

In Anthropic's Claude for Manufacturing plugin, the answers depend on the ERP. Oracle NetSuite and Infor M3 are the two options, and a plant connects one of them.

With NetSuite, he enables the Oracle NetSuite connector in Claude's connector settings. It is read and write. The sign-in picks the account, so there is no account ID to enter. The plugin's README says any skill that would change something pauses for approval first.

With Infor M3, he adds the company's Infor M3 MCP server as a custom connector in Claude's connector settings, using the server address that the company's Infor administrator provides. The plugin only reads from M3.